Old data, an informal source or conflicting signals leave a search answer with low confidence. A sample reply for that situation reports what turned up, a three-month-old chat reference to an API migration discussion, and notes that no formal decision document could be found. It then warns that the information may be outdated and suggests checking with the team for current status. Claude is shown this example in the knowledge-synthesis skill of Anthropic's enterprise-search plugin.